**Support desk reply: three reasons your cited answers look empty**

Thanks for the details about your travel policy bot. You send `search_result` blocks, the Claude API content blocks that wrap your retrieved passages with a `source` and `title`, and you see almost no citations. Your report touches three separate behaviors.

First, the switch. Citations on search results start out disabled. Two of the five blocks in your sample carry `"citations": {"enabled": true}` and three have no `citations` object at all. The boolean `enabled` must have the same value across every search result in a request, so add that object to all five.

Second, the prompt. You wrote a long paragraph begging Claude to cite, followed by "respond with JSON only." The paragraph is unnecessary. With citations enabled, a supported model such as claude-opus-5-6 adds citations on its own to the text blocks that use your passages, whether those passages arrived through a tool call or at the top level of a user message. The JSON-only instruction works against you: when a prompt asks for nothing but JSON, the response might include few citations or none, even though they are enabled.

Third, the product. Your prototype on Managed Agents follows tighter rules than your Messages API build. Managed Agents accepts `search_result` blocks only in tool results, so placing them directly in a user message is a Messages API option alone. Set `citations.enabled` to `true` in each block there as well. Your event reader looks for citations on `agent.message` events, and those events don't include them.